**Skill names in the Descope plugin for Claude?**

The Claude marketplace listing for the Descope plugin shows these six skills under "What's included":

- `auth-review`
- `auth0-to-descope`
- `azure-ad-b2c-to-descope`
- `descope-auth`
- `descope-byos-builder`
- `descope-fga-schema`

Two of them, `auth0-to-descope` and `azure-ad-b2c-to-descope`, handle migration to Descope from Auth0 and Azure AD B2C. The `auth-review` skill is a static security review for authentication and authorization vulnerabilities, while `descope-auth` integrates Descope authentication into applications. Custom React screens on top of a Descope flow belong to `descope-byos-builder`, and `descope-fga-schema` authors, edits or applies Descope FGA authorization schemas.